L'Oréal saw agentic AI as still in early stages within the company, according to the Claude case study on its conversational analytics work. It planned to expand its agentic capabilities and deepen its partnership with Anthropic. Thomas Menard, Head of Agentic Platform and LAB at L'Oréal, said: "The rise of Agentic is starting to be built and we count on Anthropic models to put us at the forefront of Beauty Tech."